**Worked example: moving PostgreSQL expressions to BigQuery**

Translating between dialects is one of the stated uses of the sql-queries skill in the Data Analyst plugin (anthropics/knowledge-work-plugins), alongside writing queries, optimizing slow SQL and building complex analytical queries with CTEs, window functions or aggregations. Its reference covers date/time syntax, string functions and performance tips for PostgreSQL (including Aurora, RDS, Supabase and Neon), Snowflake, BigQuery, Redshift and others.

Suppose a PostgreSQL query contains these expressions:

```sql
date_column + INTERVAL '7 days'
date_column - INTERVAL '1 month'
column ILIKE '%pattern%'
column ~ '^regex_pattern$'
```

**Step 1, dates.** BigQuery uses functions for the arithmetic:

```sql
DATE_ADD(date_column, INTERVAL 7 DAY)
DATE_SUB(date_column, INTERVAL 1 MONTH)
```

Any difference calculation takes the end value first and the unit last, as in `DATE_DIFF(end_date, start_date, DAY)` and `TIMESTAMP_DIFF(end_ts, start_ts, HOUR)`. Had the target been Snowflake or Redshift, the forms would be `DATEADD(day, 7, date_column)` and `DATEDIFF(day, start_date, end_date)`.

**Step 2, text.** BigQuery lacks `ILIKE`, the case-insensitive match, so the column is lowercased. Regular expressions move into functions with raw strings:

```sql
LOWER(column) LIKE '%pattern%'
REGEXP_CONTAINS(column, r'pattern')
REGEXP_EXTRACT(column, r'pattern')
```

Snowflake and Redshift would keep `ILIKE`, with `REGEXP_LIKE` and `REGEXP_INSTR(column, 'pattern') > 0` respectively for regex.

**Step 3, cost.** BigQuery bills per byte scanned, so the skill says to avoid `SELECT *`, always filter on partition columns (usually date), and preview a large query's cost with a dry run. It also recommends clustering frequently filtered columns within partitions, `APPROX_COUNT_DISTINCT()` for large-scale cardinality estimates, and `DECLARE` and `SET` for parameterized scripts.